**Q: Claude Desktop suddenly shows me "Sign in again". My company uses it on 3P with Microsoft Foundry and I signed in with my work account. Did I break something?**

That prompt means the app can no longer renew your Entra ID credential silently. Click it, and Claude Desktop reopens whichever sign-in flow your administrator configured. The trigger depends on that flow. With the device-code flow or the browser flow, the prompt appears when the refresh token that the app stored expires or is revoked. With the broker flow, where the operating system's identity broker holds the credential, it appears when the broker can no longer renew the token silently.